**A bad key, token, helper script or header in Claude Code counts as an authentication error**

Problems with credentials and problems with request headers land in one Claude Code category, authentication. A bad key shows `Invalid API key`, a bad external token shows `Invalid auth token · Fix external auth token`, and a broken helper script shows `Your apiKeyHelper script is failing`. Header trouble appears as `Invalid ANTHROPIC_CUSTOM_HEADERS · Fix the environment variable` or `Invalid request header from the environment · Fix the environment variable`. An unresolved method gives `Could not resolve authentication method`.